**A cleanup script meets a bucket nobody uses**

Aiko's cost-cleanup script at a photo-book printer flags cloud resources that no project uses. It found a bucket that every workspace has left, and she has to decide how the script should treat it.

The bucket is customer-owned storage for Enterprise Frontier Safeguards (EFS, in beta) on Claude Platform. Its External Storage record in the Admin API has a `status.type` that matches a label under **Storage destinations** in the Claude Console:

- `pending_configuration` (Needs setup): registered, not yet activated.
- `available` (Ready): activated, with no workspace using it.
- `active` (Active): at least one workspace is set to use it.
- `draining` (Draining): no workspace uses it now, but at least one did before.

Aiko's bucket reports `draining`. That status calls for keeping both the bucket and Anthropic's access to it, so the script must leave it alone.